"I don't just need something to do the job for me. I need to understand what I'm doing." That was Ingrid's complaint as a graduate student who had inherited her lab's Runpod account without ever having used the service. A tool that only executed tasks would leave her as lost as before.

The Runpod plugin in the Claude marketplace, which is Anthropic verified and provides the official Runpod agent skills and MCP server, goes beyond execution. It runs Runpod tasks involving pods, serverless, templates and volumes with `runpodctl` and `flash`, and its listing adds "plus conceptual guidance and worked golden paths."

Those two additions speak to Ingrid's problem. The conceptual guidance addresses the ideas, and the worked golden paths give her routes already worked through. Both are included in the same plugin, listed at claude.com/marketplace/plugins/runpod.